A law student who wants to be questioned and challenged without being handed the answer can run `/law-student:socratic-drill`, whose pattern is "It asks, you answer, it pushes back"; this agent is called Socratic Drill Sergeant. A student who wants comments on the structure of a draft while keeping the writing their own can run `/law-student:legal-writing`, the Legal Writing Critic, which never rewrites. Each comes from `law-student`, a plugin in Anthropic's Claude for Legal repository.